`max_tokens` (`maxTokens` in Java and PHP, `MaxTokens` in C# and Go) can't go above 128,000 in a batch request to Claude Opus 5.6; higher values return an error. The `output-300k-2026-03-24` beta header doesn't change that, although it raises the cap to 300,000 on Claude Opus 5.5, 5, 4.8, 4.7, and 4.6 and on Claude Sonnet 5.5 and 5. Ask for 128,000 tokens or fewer, or leave a workload on its current model if it needs longer output in a single turn.